`advisor_redacted_result` is the encrypted form of advice that the Claude API's advisor tool (beta) returns when `claude-opus-5-6` is the advisor model. In a multi-turn conversation, your application returns the full assistant content in later requests, with every `advisor_tool_result` block exactly as received. On the next request the server decrypts the content and renders the advice into the prompt of the executor, the model doing the task. Passing blocks back works identically for any advisor model, whether its advice is encrypted or plaintext.